**Is an instant retry loop harmless?**

*I figured rate-limit errors are temporary, so my Claude eval just retries immediately until the call works. A reviewer flagged it. Why?*

The reviewer is right. Under rate limits, a zero-delay retry loop multiplies your cost without showing it, and it can escalate a single transient 429 into a torn-down batch.

For 429 and overloaded errors, the runner should do two things. First, back off with jitter, meaning it waits before retrying and adds randomness to the wait. Second, cap the number of attempts so that a case can't retry without end. Record the retry count with the attempt as well, so the retries show up in your results.